Monday morning, the invoice-matching agent at an accounting software firm is stopped. A developer who has paused and restarted this agent many times on self-hosted Claude Managed Agents finds that she can't bring it back this time.

What matters is who paused it. Anyone who can update an agent can pause and resume it. An agent paused by risk detection or by an administrator is the exception: only an administrator can resume it.

Risk detection reviews agent sessions and flags risky ones, and it has an automatic pause option that only an administrator can turn on. High-risk sessions created in the last 24 hours count toward that pause. Whether automatic pause or an administrator stopped the invoice agent, the developer's next step is the same: ask an administrator to resume it.